# The `diagnostics` parameter in a Message Batch request

`diagnostics` is an optional parameter in the `params` of a Claude Message Batch request that provides request-level diagnostics. Supplying `previous_message_id` in it makes the response include `diagnostics.cache_miss_reason`, which explains any prompt-cache divergence from that prior request. In the example, `PRIOR_MESSAGE_ID` is a placeholder for the earlier message's ID.

```json
"diagnostics": {"previous_message_id": "PRIOR_MESSAGE_ID"}
```